**Q: I'd assumed the Private Equity plugin for Claude was only a prospecting tool for finding companies to buy. Is that right?**

No, its scope runs further along the deal lifecycle. Deal sourcing is part of it, but the plugin's listing in the Claude marketplace summarizes its purpose this way: "Screen deals, run due diligence, build IC memos, and track portfolio performance for private equity workflows." That names four activities. Screening deals is the first look at opportunities. Due diligence is the investigation of a target company. IC memos are the documents prepared for a fund's investment committee, which approves deals. Tracking portfolio performance concerns the companies a fund already holds. A private equity team can therefore use the plugin both before and after an investment is made.